**Q: I'm a quality manager with no data background. A colleague said the `data-consolidate` report is meant for people like me. Is it?**

Your colleague is right about the intent. The `data-consolidate` skill in Anthropic's Claude for Manufacturing plugin instructs Claude: "Write it for a plant person, not an engineer." The data quality report, which explains the records that failed to join across the plant's systems, has to let a quality manager or a supervisor read it and know what to go fix, in their own vocabulary. The skill sets a blunt test for this: "If it reads like a diff, it has failed." A diff is a technical listing of differences between two files.